**The GitLab connector in Claude Tag**

The GitLab connector is the Claude Tag connection that gives Claude access to an organization's GitLab projects. Once it is set up, Claude can read repository contents, manage issues, review merge requests and comment on them, and check the status of pipelines. These abilities are available from any channel where the GitLab connector applies. Every one of them runs through the GitLab API.